A product owner at a university wants to replace the old course registration system, and she also wants it to work differently, because its rules no longer match how students enroll. Copying the existing behavior onto new technology would not help her.

Anthropic's guide "How to prepare for AI-driven code modernization projects," published September 23, 2026, calls this a reimagine modernization: a greenfield rebuild on a new architecture with modified behavior, chosen when the behavior needs to change alongside the code. Its target, the end state of the project, includes everything a transform (a cross-stack rewrite with fixed behavior) needs: a runtime version and package set, plus the language, frameworks and architectural conventions. It adds a written behavioral spec for the new system. The guide says this spec should be detailed, written down and agreed with user groups.